**A 400 means my request is malformed, doesn't it?** I keep re-checking the JSON my code sends to the Claude API from a `limited` cloud sandbox in Claude Managed Agents (beta).

**Answer:** Read the message first, because three sandbox restrictions also use status 400:

1. A Messages API request redeeming a fallback credit: includes `cannot be redeemed from a sandbox with restricted network access; retry without it`.
2. Validating an `mcp_oauth` vault credential: starts with `Requests sent from a sandbox with restricted network access are not allowed to validate a credential.`
3. Other calls restricted with 400: starts with `Requests sent from a sandbox with restricted network access are not allowed to use this endpoint.`

For any match, move the call out of the sandbox. The first case can also be retried without the credit.